**Q: `jwks.inline.keys` on `anthropic_federation_issuers` is a Terraform list of key objects, yes?**

No, its type is String. In the `anthropic_federation_issuers` data source of the Anthropic Terraform provider, an issuer's `jwks` attribute describes how signing keys are obtained for signature verification, and `inline` is one of its three nested attributes, alongside `discovery` and `explicit_url`.

The `jwks.inline` attribute has a single field, `keys`, which is read-only and holds inline JWK (JSON Web Key) objects. Although it holds key objects, the schema declares `keys` as a String rather than as a list or nested attributes.